**Additional working directories and the critical-path check**

Additional working directories in Claude Code, along with their parents, count as critical paths (directories protected from `rm` and `rmdir`) under one condition only: the removal must be a glob under one of them.

```bash
rm -rf <dir>/*   # triggers the check
rm -rf <dir>     # doesn't trigger this check
```

Removing the directory itself by name falls outside this particular check.